Ivan runs several Claude Code agents side by side in split terminal panes, with one agent coordinating the rest. After he cleared the conversation, a plan he had approved didn't seem to count anymore, and an agent left over from an earlier run had its requests turned down.

Both outcomes come from Claude Code 2.1.323. Split-pane agent teammates now check that requests come from their team lead, the coordinating agent. Two consequences follow. A teammate that outlives its lead has its asks refused, which is what happened to Ivan's leftover agent. Plan approvals also have to be re-sent after `/clear` or `/resume`.

So after either of those commands, Ivan makes sure the plan approval is sent again.